**Q: I'm new to Claude plugins and I'm trying to work out what I could actually type once I add the SearchAtlas Toolkit. Which slash commands does it list?**

The Claude marketplace listing for the SearchAtlas Toolkit plugin shows these six commands:

- `/build-website` generates a new marketing website from brand vault data.
- `/business-report` produces a deep dive on a single business.
- `/help` is the command reference.
- `/launch-website` plans a complete new-site launch.
- `/my-account` gives an overview of your SearchAtlas account.
- `/onboard-client` is a guided wizard for bringing a new client into SearchAtlas.

For someone just starting, `/help` lists all `/searchatlas:*` commands along with the SearchAtlas capabilities each one uses.